A Compliance API transcript that lacks Claude's half of a voice call, or Claude's earlier turns from before the session moved over from another product, shows known limits of one product's coverage. The same transcripts also exclude, among other content, helpline banners, election information banners, memory, internal tools, and the inputs and results of many other tools. These gaps belong to Claude Duet sessions, which Claude Enterprise organizations retrieve in beta through the remote session endpoints.